On the release calendar for a ski-rental booking site, "publish the Claude login" sits on the morning of opening day with fifteen minutes allotted. The developer should move part of that work earlier.

Publishing an OAuth app for Sign in with Claude, a beta service, can ask for a DNS TXT record that shows she controls the app's domain, meaning the domain of its homepage. DNS changes can need as long as 48 hours to take effect, so a record added on opening morning may not be visible in time.

She doesn't have to wait for the publishing dialog to get the record. The app's page in the Claude Console has a checklist with a **Prove your domain** step. There she can set the homepage, obtain the record early, and add it where she manages DNS, well before the app must be live.